The circumstances that call for a Claude Code plugin agent are stated in flat prose on the pattern "Use this agent when... Typical triggers include [scenario 1], [scenario 2], and [scenario 3]." Worked scenarios are kept in the agent body under "When to invoke", and the prose ends by pointing there. In the AI-Assisted Agent Generation Template of the plugin-dev plugin, the JSON field that holds this text is `whenToUse`.